Finding out which sessions could lose their `/workspace` volumes is a step to take before upgrading self-hosted Claude Managed Agents on Kubernetes from 0.16.0 or earlier. Every 5 minutes, the component that manages an environment's sandboxes, called the dispatcher, logs lines that name these sessions after `session_id`. This command filters for them:

```bash
kubectl -n cma logs deployment/cma-dispatcher --since=6m \
  | grep "could not check the claim's session" | grep "403 Forbidden"
```

Repeat it for each environment with the right namespace substituted for `cma`. When an expected session doesn't show up, try again after waiting.